A sports statistics site has a folder of scripts that use the `ant` CLI to start Claude Managed Agents sessions after each match. The company now plans to run the agent service on its own machines, and the scripts' author has blocked out a month to learn a new interface.

Self-hosted Managed Agents doesn't come with a different interface. Your server, meaning the service as you run it with its own database, has the same API as the hosted service that Anthropic runs. The `ant` CLI and the SDK both work with it, and the rest of the Managed Agents documentation still applies.

There are exceptions, because some features exist only on the hosted service. A better use of the author's time is to list the features the match scripts depend on and check each against the documented differences from the hosted service before committing to the move.